**Retrying an unlink and reading an empty result**

If you aren't sure that a Linked billing unlink went through in Claude Platform OAuth (beta), sending the same `connection_id` to `https://auth.claude.com/v1/oauth/revoke` again is safe. When no connection is left to end, the response's list of ended connections, `revoked_connection_ids`, comes back empty. An unknown ID usually produces the same empty list, so look up the customer's status with `GET /v1/user_profiles/{id}` to be certain. This Python snippet handles the empty case, where `response` is the revoke endpoint's reply:

```python
ended = response.json()["revoked_connection_ids"]
if not ended:
    print("No connection found to end; check whether the customer is linked")
```